Claude Opus 4.6's 1M-token context window led to a 15% decrease in compaction events for one customer quoted in Anthropic's general availability announcement. Compaction condenses the context a model is holding. The customer said that previously it had to compact as soon as users loaded large PDFs, datasets, or images, "losing fidelity on exactly the work that mattered most."